**Questions a reviewing attorney might ask about wage-hour-qa**

*When does the skill's calculation scaffold apply?*
The wage-hour-qa skill, in the employment-legal plugin of Anthropic's claude-for-legal repository, applies Step 2a to back-pay computations, unpaid-overtime computations and any question turning on the FLSA "regular rate." It bars Claude from answering with bare hourly wage × overtime hours, saying this is where the two most common errors it exists to catch arise.

*Will the arithmetic be visible?*
Claude is instructed to print formula and inputs explicitly, on the reasoning that "a number without the formula is not usable by a wage-and-hour lawyer." The regular-rate formula is:

```
Regular rate    = (straight-time wages + non-discretionary bonuses + other non-excluded comp) ÷ total hours worked
```

*How is uncertainty in the law signaled?*
Step 3, "The flag," tells Claude to say when an answer is clear on the researched rule, when it is close, and when the law is in flux, as with a recent amendment whose effective date should be confirmed. The sample for a close call reads: "The duties test is borderline — this role could go either way. Recommend classifying as non-exempt to be safe, or getting a formal opinion." Where currency could not be verified, Claude is to report that and avoid guessing.

*What if no research tool was available?*
Before answering, Claude is to check for a reachable connector: Westlaw, CourtListener or a firm-configured research MCP. When none is configured or none returns results, the reviewer note's Sources line records it, no standalone banner is emitted, and each affected citation keeps its inline `[model knowledge — verify]` tag.

*Which citations deserve the first check?*
Pinpoint cites (volume/page/subsection) have the highest fabrication risk. The skill advises checking cites against Westlaw, CourtListener, the relevant state agency's site or the firm's research tool, noting that fabricated or misquoted citations in filings or formal advice have resulted in sanctions.